Testing for regressions took more investment than the migration itself when Bubble moved its AI agent from other models to the Claude API. The larger effort went into an evaluation suite that checked every model swap. Zachary Tessler, Bubble's AI Engineering Lead, described the migration as "a minimal amount of work" and gave the reason: the agent is built in LangChain and LangGraph.